Wen has inherited a captioning service from a colleague, and its settings describe the form of the incoming meeting data with a bare `5`. She wants to know what that means and what the other choices are.

The number comes from the `MEDIA_CONTENT_TYPE` enum of Zoom RTMS, the protocol that sends a meeting's audio, video, screen share, transcript and chat data to a client. According to the RTMS data types reference in the Zoom plugin for Claude (anthropics/knowledge-work-plugins), 5 is `TEXT`, which is used for transcript and chat, and that fits a captioning service.

The enum has six values. `UNDEFINED` is 0 and is the default. `RTP` is 1 and stands for real-time audio/video. `RAW_AUDIO` is 2 and `RAW_VIDEO` is 3, for raw audio data and raw video data. `FILE_STREAM` is 4, and `TEXT` closes the list at 5.